To get its auction catalog loaded ahead of bidding, an online antiques marketplace sends Claude a throwaway question and discards the answer. The developer dislikes generating text nobody reads.

Cache pre-warming on the Claude Messages API removes the answer altogether. With `max_tokens: 0`, the API reads the prompt into the model (here `claude-opus-5-6`), writes the prompt cache at any `cache_control` breakpoint, and returns immediately without generating output. The response has an empty `content` array and a fully populated `usage` block. These two fields show the expected result:

```json
"content": [],
"stop_reason": "max_tokens"
```

Code should not look for text in that response. Such a request is rejected with an `invalid_request_error` if it sets `stream: true`, extended thinking (`thinking.type: "enabled"`), structured outputs (`output_config.format`), or a `tool_choice` of `{"type": "tool", ...}` or `{"type": "any"}`.